**I set thinking retention to 1 so that Claude would still have its reasoning from the previous answer when the user follows up. Correct?**

Not quite. With the `clear_thinking_20251015` strategy of Claude API context editing (beta header `context-management-2025-06-27`), the count in `{"type": "thinking_turns", "value": 1}` includes the assistant turn in progress. A follow-up question from the user starts a new turn, and that new turn takes the single slot. When a request ends with such a message, a value of 1 clears the thinking from every earlier assistant turn, the previous answer included. The exception is a user message holding only `tool_result` blocks, which continues the current turn. To retain the previous turn's thinking as well, use a value of 2.